**Claude Tag: a missed week grouped by topic**

Claude Tag can recap a week of Slack conversation you missed and organize the summary by subject. Paste this message in a channel Claude is in:

```text
@Claude summarize what I missed last week, grouped by topic.
```

The phrase "grouped by topic" tells Claude how to arrange the result, and "last week" sets the period to cover. The summary is returned once, in the thread where you asked.